`connectors_used_count` in Claude Enterprise Analytics API user activity counts successful connector calls made in Cowork cloud sessions. These sessions run in Anthropic-managed environments instead of on the user's machine. The field appears in both `cowork_metrics` and `chat_cowork_unified_metrics.sessions`. For dates before November 9, 2026, it omits most cloud-session calls, and those earlier dates are not restated. Avoid comparing totals from either side of that date. The latest available day can also read low until the following day's data arrives.